Green ticks fill the dashboard of a public aquarium's feeding-schedule agent, and the curator wants to know which actions were waved through by a standing rule and which were actually assessed.

Each tick corresponds to `evaluated_permission: "allow"` on a Claude Managed Agents tool-use event. Two policies can produce it, and the `evaluation` object tells them apart:

```json
{ "type": "always_allow" }
{ "type": "auto", "evaluated_permission": { "type": "allow" } }
```

The first form means that the tool's resolved policy was `always_allow`. The second means that the `auto` policy applied, under which the server evaluates each call, and the server determined this one safe. Either way the call ran.

Custom tools are the exception. On an `agent.custom_tool_use` event, `"allow"` means that the call is your application's to run, so the dashboard should not show it as done until the application has executed it.